An AWS account that sends Claude requests through Amazon Bedrock might already be tied to one Anthropic organization for user profiles, which identify the end customers behind requests. Trying to connect that same account to a second organization fails, and so does trying it with a Google Cloud project used for Claude Models on Google Cloud (Google managed). The refusal comes from the Verification Portal, which won't accept anything that has a link to a different organization.